The developer of a street-festival permits planner has two items on her to-do list: a "send follow-up" box on every agent thread, and a nightly script that tidies away the threads left by finished workflow runs.

Both change once she reads `session.thread_status_terminated` in Claude Managed Agents (beta). After this event, the thread accepts no further input, so the follow-up box must be disabled for it.

The event is not always a failure. A thread can terminate because it was archived or because it hit an unrecoverable error, among other causes. An advisor thread also terminates when its consultation ends. A neutral label such as "closed" fits better than "crashed."

The nightly script can come off the list, because the server archives a workflow run's threads itself.